After you delete the Secrets of a Claude Enterprise MCP tunnel's Helm install, `kubectl -n mcp-tunnel get pods,secrets` may still show pods from a failed setup Job. Clear the Job and its objects by selecting the name `mcp-tunnel-setup`:

```bash
kubectl delete job,sa,role,rolebinding,netpol -n mcp-tunnel \
  --field-selector metadata.name=mcp-tunnel-setup
```

Should an object remain on an Argo CD install, open it with a tool such as `kubectl edit` and take out the finalizer `argocd.argoproj.io/hook-finalizer`.